**The aquarium bot that gave up on shortening chats**

Fishkeepers log water readings with a chatbot for weeks. Its developer sets an "already condensing" marker so that two summaries never run together. After one attempt returned nothing usable, the marker stayed set and the chat grew unchecked.

Background compaction (Messages API, in beta on select models, header `compact-2026-09-04`) summarizes older messages in a separate request while the conversation continues. A second compaction request shouldn't start until the first is swapped in or has failed. A response whose `stop_reason` isn't `"compaction"` carries no compaction block and counts as failed, so nothing is pending afterward and a fresh request may begin. Clear the marker on completion, whatever the outcome. In Python, with `pending` as the request's `Future` and `sent` as the count of messages it held:

```python
if pending is not None and pending.done():
    summary = pending.result()
    if summary.stop_reason == "compaction":
        history[:sent] = [{"role": "assistant", "content": summary.content}]
    pending = None
```